Linked billing (beta) is supported by ClickHouse Cloud, the analytical database whose ClickHouse Agents feature is powered by Claude. It has one stated condition: Anthropic must bill the customer's Claude Platform organization directly. A customer who meets that condition can link the organization in ClickHouse Cloud, and Anthropic then bills the customer for the Claude usage there.